**Do I have to stitch Claude's streamed chunks together myself in PHP?**

*Q: As I understand it, streaming from Claude in PHP means concatenating every chunk into a string, then writing extra code to rebuild tool arguments and token counts. Is that just the cost of streaming?*

No, and you shouldn't join the deltas (the incremental chunks) by hand. The Claude PHP SDK ships a helper for this job, `Anthropic\Lib\Streaming\MessageAccumulator`. You feed it the events from a stream and it assembles the complete final message. That message includes the parsed tool input, the stop reason and the usage figures.

```php
use Anthropic\Lib\Streaming\MessageAccumulator;

$accumulator = MessageAccumulator::forMessages();
foreach ($stream as $event) {
    $accumulator->accumulate($event);
}
```

Here `$stream` comes from `$client->messages->createStream(...)`. After the loop, confirm `$accumulator->isComplete()` and take the result from `$accumulator->message()`.